Claude Ship is an Anthropic product that helps automate pull requests on GitHub. Three agents do the work: Code Review, PR Steward and Claude Approvals. Between them they can review pull requests, work on fixes, and approve the ones that a team's policy allows. The code in the pull request can come from a person or from a coding agent. Anthropic warns that Claude Ship uses AI and may miss bugs, security vulnerabilities or other issues.